An MCP host that sees `skill://acme/billing/refunds/SKILL.md` can tell that the skill's name is `refunds` before opening the file. This works because the directory segment just before `SKILL.md` must be identical to the `name` field in that file's frontmatter, so a skill whose frontmatter says `name: refunds` has to sit at a path ending in `refunds`. The Agent Skills specification has the parallel rule that `name` matches the parent directory. SEP-2640 (MCP Skills Extension, created 2026-04-23) states it as a MUST on the final `<skill-path>` segment.